An effort sweep on the Claude API, meaning one prompt sent at every effort level with tokens and time recorded, needs input from the developer's own app. Anthropic's example ships with a sample question about whether six engineers should split a monolith into microservices, and that prompt is meant to be replaced with real requests. Token counts and seconds are only part of the review. The developer also reads the answers that Claude returned at each level.